Forecasting next year's spend, the platform lead at a freight-quoting service applies one flat adjustment for every Claude Opus upgrade of its issue-resolving agent. The measured history does not fit a flat number.

Anthropic tracked cost per solved task on a 478-problem SWE-bench Pro subset, with each model at its shipped defaults and priced as a customer is billed. Going from Claude Opus 4.7 to Claude Opus 4.8 (one run each) left the share of solved tasks unchanged and cost 14% less per solved task. Going from Claude Opus 4.8 to Claude Opus 5 (two runs) solved 12 more points of tasks and cost 21% more per solved task. Scores on this subset are not comparable to the public leaderboard.

The lead should treat each upgrade as its own test: run both versions on the service's real issues and record solve rate and cost per solved task.